**Project boundaries in Enterprise Frontier Safeguards on Google Cloud**

Enterprise Frontier Safeguards (EFS), in beta and labeled Preview by Google Cloud, stores retained prompts and responses in a Cloud Storage bucket. For a platform, meaning a company that serves Claude to its own end customers through Claude Models on Google Cloud (Google managed), the Google Cloud project is what separates EFS traffic from other traffic. Three boundaries follow.

The first concerns who may call through the EFS project. Each end customer has a user profile whose ID goes on every request. On the models that EFS covers, a request that lacks an active profile is refused. The platform's internal workloads, and end customers who have no EFS, therefore run in different projects.

The second appears when an end customer holds their own encryption key and bucket. That customer's Messages API requests can't go through the project where the platform saved its bucket. The platform asks its Anthropic account team to set up the sending projects, which must have no EFS bucket set and must not be used for EFS by any other organization. Breaking either condition might make requests fail, or might keep the customer's data from ever arriving in their bucket. Safety Cases, which appear when automated review finds possible misuse, also go to the customer's bucket in this arrangement.

The third concerns the project that contains the buckets. It can hold EFS buckets for a single organization, and a bucket the platform sets on a customer's profile is counted as the platform's. If some other organization has had EFS buckets in that project within the last 33 days, the customer uses a separate project. That other organization could be another platform's, or the customer's own.